**Streaming: where are the deltas for the web search result?**

My Claude API stream parser handles client tool calls fine. With web search enabled, it waits for deltas on the result block and none arrive.

**Answer:** None will. Server-tool events travel in the normal server-sent events (SSE) stream, but the call and the result arrive differently.

The call, a `server_tool_use` block that Claude makes directly, streams like a client `tool_use` block: one `content_block_start` event, then `input_json_delta` events carrying the input. Your existing logic fits that part.

The result block, `web_search_tool_result` for web search, comes complete inside a single `content_block_start` event with no deltas. Read its content from that event.